**One key, two Claude Code mods, no button pressed**

If two mods each draw a row in Claude Code's band above the prompt and bind their buttons to the same key, pressing it in the terminal triggers neither. To identify the clash, disable the other row-drawing mods one by one and retry the key after each. Once it responds, you've found the competing mod. Either its author or you must then pick a different value for one button's `hotkey`.